Jordan Christensen, SVP of Data and AI Engineering at the healthcare company League, started using Claude Fable 5 on its release day. In Anthropic's Claude Enterprise case study on League, Christensen said: "I went into Fable the day it came out and started using it, and I was unlocked even further." Christensen added that it was changing the way they worked.